A backend developer named Tomas is building an internal dashboard that turns environment changes into readable lines. His first version assumed every change record had the same fields, and it broke on the second record it met.

In the Claude Compliance API, the `environment_updated` activity returned by `GET /v1/compliance/activities` has an `updates` array whose entries come in nine shapes. The `type` field tells them apart:

- `name`
- `description`
- `visibility`
- `network`
- `metadata`
- `init_script`
- `environment_variables`
- `packages`
- `products`

Tomas should branch on `type` and write one formatter per shape. A `network` entry carries `previous_value` and `current_value`, a `metadata` entry carries key counts, and a `name` entry carries nothing beyond its `type`. Since `updates` is an array of the field-level changes applied in that update, his code loops over it instead of reading a single change.